Access to MCP tunnels in Claude Enterprise, the feature that connects private Model Context Protocol (MCP) servers to claude.ai, comes only by asking your Anthropic account team. Include your organization ID, found under **Organization settings > Organization and access**. After the organization has access, an Owner sees **Tunnels** in **Organization settings**. Owner here means a member who holds either the Owner role or the Primary Owner role.